An agent writing to its mounted files and a host-side script editing the same memory are two writers on one Claude Managed Agents memory store (public beta). The script's read, modify and write-back cycle could clobber what the agent saved in between. Optimistic concurrency prevents this by making the write depend on the content hash seen at read time. The Python SDK method `client.beta.memory_stores.memories.update` supports it through the `precondition` argument, whose one supported type is `content_sha256`.